**`allowedAdminConsoleOrgUUIDs`**

`allowedAdminConsoleOrgUUIDs` is a managed setting that Claude Code 2.1.336 added. It applies the settings of an Enterprise Admin Console organization (one managed in Anthropic's Enterprise Admin Console) after sign-in. The Claude Code changelog sets it against another setting, `forceLoginOrgUUID`, and names the difference between them: with `allowedAdminConsoleOrgUUIDs`, API keys and tokens are still allowed.